**How to start using skills that come from your organization**

On Claude Team and Enterprise plans, a skill (a package of specialized knowledge and workflow instructions that extends what Claude can do) can reach you from a colleague or from your organization's directory. Each route has its own steps.

*A skill a colleague shared directly with you*

1. Open your skills list and go to the "Shared with you" section.
2. Review the skill before enabling it. A colleague's skill can be a less-trusted source, so read the bundled files, check code dependencies and resources such as images or scripts, and look for instructions or code that direct Claude to potentially untrusted external network sources.
3. Toggle the skill on.

You can switch it off whenever you like, or delete it from your list if you have no use for it.

Enterprise users may find step 3 already done. A directly shared skill that passes Anthropic's automated checks can arrive turned on, and a notice offers two buttons, "Turn off" and "View." Should the skill change later, it may switch off until you review it and turn it back on.

*A skill in your organization's directory*

1. In Cowork, click "Customize" in the left sidebar. With the new look, the label is "Explore."
2. Click the "+" button, which opens the directory.
3. Select the Skills tab.
4. Find the skill and click "Install."

Toggling off an installed directory skill takes it out of your sidebar. The directory keeps it, so you can re-enable it later.